Qlane test runs have two triggers, according to the connector's listing in the Claude marketplace. A run starts on a pull request, or it starts whenever the user asks for one. Qlane is the connector that runs an app and tests it in a real browser, then lets the user read what the run found.